A job-matching site switched its Voyage AI embeddings (numerical text vectors, from a third party because Anthropic has no embedding model) to the most compact format. Its validation check then failed: it expected 1024 numbers per résumé and received 128. The developer suspects the response was cut off.

Nothing is missing. On supported Voyage AI models, setting `output_dtype` to `binary` or `ubinary` quantizes each dimension to a single bit, then packs those bits into 8-bit integers. The returned list is therefore 1/8 as long as the embedding's actual dimension, so 1024 dimensions arrive as 128 integers.

The fix is to make the check expect the dimension divided by 8 and to store the matching integer type: `binary` returns signed `int8` values, and `ubinary` returns unsigned `uint8` values. Each integer holds eight dimensions and should not be read as one.